Pattern 40, "One-line-proof-too-clean", is a check in verifier_patterns.md, a reference file of the math-olympiad plugin in anthropics/claude-plugins-official. It tells a verifier to pull out the proof's key step and state it as a lemma in full generality, with nothing specialized to the particular objects the proof handles. The verifier then tries a 2×2 counterexample against that general lemma. The same file advises running Pattern 40 on any proof that feels too short.